**On the VPN, yet Claude can't connect**

Owen, a network administrator at a logistics company, deployed a shipment-tracking integration on the internal network. His laptop is on the VPN and reaches it fine, but chat in the Claude app won't connect to it.

His laptop's access doesn't matter. The integration is a remote MCP (Model Context Protocol) server, and chat in the Claude app connects to such servers from Anthropic's cloud, not from the user's own computer. A server on a private network, behind a VPN, or blocked by a firewall won't connect.

Owen needs to make the server reachable over the public internet on the standard HTTPS port, 443. He should also add a sign-in before real users connect, because a remote MCP server without one accepts requests from anyone who has its URL.